Dev, a freelance game programmer, installed a plugin from a client's catalog, yet nothing it was supposed to add showed up in Claude Code. The client insisted their file had passed its checks, so Dev began removing and reinstalling things at random to find the cause.

The quicker route in Claude Code is one command:

```bash
claude plugin list
```

It shows a plugin that failed to load along with its error. That matters because the client's check, `claude plugin validate`, doesn't catch everything: after it passes on a plugin marketplace (the catalog defined by `marketplace.json`), errors can still occur at install or load time, such as a failure to fetch the plugin's `source`, the setting that says where the plugin comes from. Dev can send the client the exact error text, and look it up on Claude Code's Troubleshoot plugins page, which covers load-time messages.